If the requirement is 1M tokens of context, 128K tokens of output and `medium` default effort, three Claude models meet it, and budget and recency separate them. Paying $4 input / $20 output per million tokens buys Claude Opus 5.6, and $2 / $10 buys Claude Sonnet 5.6. Both have always-on adaptive thinking and knowledge that is reliable through October 2026. The lowest rates, from $0.10 / $0.50, come with a June 2026 cutoff and adaptive thinking that is not listed as always on, and they belong to Claude Haiku 5.5.